`CLAUDE_ENV_FILE` holds the path of a file where a Claude Code SessionStart hook writes `export` statements to set variables for the shell commands Claude runs later in the session. Write with append (`>>`) so that variables set by other hooks are preserved. The `-n` test skips the writes when the variable is empty or unset.

```bash
#!/bin/bash

if [ -n "$CLAUDE_ENV_FILE" ]; then
  echo 'export NODE_ENV=production' >> "$CLAUDE_ENV_FILE"
  echo 'export DEBUG_LOG=true' >> "$CLAUDE_ENV_FILE"
fi

exit 0
```